**Model training job triggered from code execution, way over the time limit**

*So Claude's script (programmatic tool calling, Messages API) kicked off my training tool. It runs maybe half an hour, and the script only hangs around for about 4 minutes. Can I reply "running" and fill it in afterwards?*

No. `status: "running"` belongs to async tools, and calls from Claude's code can't be async. Split the exchange in two instead. First, within the roughly 4-minute wait, return a final result whose text says the work is still going:

```json
{ "type": "tool_result", "tool_use_id": "toolu_07", "content": "Training job 31 started and continues. Output is not ready yet." }
```

Then let Claude fetch the output through a later tool call. To avoid such calls in future, set the tool's `allowed_callers` to `["direct"]`.